A tutoring platform grades essays with agents on its own servers. Support staff keep asking how long the unluckiest student's job has been waiting, and a count of queued jobs doesn't answer that.

The `oldest_queued_at` field does. Self-hosted Claude Managed Agents (beta) returns it from `GET /v1/environments/{environment_id}/work/stats`, as the timestamp of the oldest work item still in the queue. An item counts if it is waiting to be claimed by a worker, or if it has been claimed but not yet acknowledged. Subtracting the timestamp from the current time gives the wait.

Dashboard code must handle the empty case. When no such item exists, the value is `null`, which appears as `None` in Python and Rust, `nil` in Ruby, `Optional.empty()` in Java and `""` in Go. Java and PHP name the field `oldestQueuedAt`; C# and Go use `OldestQueuedAt`.